A consultant working on a client's laptop finds an older Claude Code build, from before v2.1.307. His mod's pane shows the standard content, and a `ui.render (Pane) refused:` line ends with `; the engine drew its own`. His tree is tiny, so shrinking it makes no sense to him.

The version explains it. Before v2.1.307, a `refused:` line at any render site reported any tree that failed validation, whether or not size was the problem. For the `Pane` and `AbovePrompt` sites, the line ended with `; the engine drew its own`.

On those releases he reads the reason given after the site's name and fixes what it names. From v2.1.307, a `ui.render (<site>) refused:` line means the tree at that site exceeds a size limit, and the remedy there is returning smaller trees.